`client.beta.sessions.events.stream` and `client.beta.sessions.events.list` are the two Python SDK calls behind the Claude Managed Agents consolidation pattern, which recovers events missed while a stream was down. The first opens the live SSE stream, the second fetches the session's history, and a set of IDs filters duplicates.

```python
def connect_with_consolidation(client, session_id):
    stream = client.beta.sessions.events.stream(session_id=session_id)
    history = client.beta.sessions.events.list(session_id=session_id)

    seen = set()
    for ev in history:
        if not ev.processed_at:
            continue
        seen.add(ev.id)
        yield ev
    for ev in stream:
        if ev.id not in seen:
            seen.add(ev.id)
            yield ev
```

History events without `processed_at` are still queued, so the loop skips them and the stream supplies them later.